Deshawn's end-of-week inventory routine at the bike shop takes roughly 25 minutes, and he wants to demonstrate it so that Claude can turn it into a reusable workflow. He plans to record a skill in Cowork in Claude for Mac, which the Pro, Max, Ultra, and Team plans include.

The whole routine won't fit, because a recording can run for about 10 minutes. He should choose a part that he can finish in that time. While he works, the capture bar shows that recording is in progress and counts the steps it has captured. A countdown appears there when about a minute is left. Running out of time doesn't lose his work: at zero, recording stops and everything captured up to that point is sent to Claude, the same as if he had clicked "Done."